For `localhost:8080` inside the tunnel agent's container to reach Anthropic's mcp-proxy, the two containers have to share a network namespace, and `network_mode: "service:mcp-proxy"` arranges that. The agent also needs the tunnel token, which is kept in `.env` instead of the Compose file: the entry `- TUNNEL_TOKEN` under `environment` carries no value, so the variable passes through from `.env`. Both lines are part of the cloudflared service that the `/create-docker-mcp-tunnel` command (mcp-tunnels plugin) defines for an Anthropic MCP tunnel.